**Using `tail` on Claude for Desktop's MCP logs**

The `tail` command with `-n 20 -f` lists recent entries from Claude for Desktop's Model Context Protocol (MCP) log files and keeps following them as new lines arrive. The pattern `mcp*.log` matches both `mcp.log` and the per-server `mcp-server-SERVERNAME.log` files.

On macOS:

```bash
tail -n 20 -f ~/Library/Logs/Claude/mcp*.log
```

On Linux:

```bash
tail -n 20 -f ~/.config/Claude/logs/mcp*.log
```